**We've got several agents on our own Managed Agents server, all reaching an MCP server behind an authorization server with a token I hand out. Can each agent get its own token instead?**

Yes. Workload authorization grants came to self-hosted Claude Managed Agents in beta on December 9, 2026, as part of agent identity. With them, your server can get an OAuth access token for each agent, in place of a token that you supply. The agents can then call MCP servers that an authorization server protects.

This self-hosted addition followed by one day the beta launch of the same feature for Managed Agents on the Claude API, which happened on December 8, 2026.